Inviting a member to a Claude Console organization counts as a sensitive action, and by default a Console Admin API key can't perform sensitive actions. Managing federation or service accounts is also outside that key's reach. Automation for any of these tasks points to the organization's other admin credential, the token with the `org:admin` scope.